The trade-study-report skill in Claude for Manufacturing starts from a stated premise: "The analysis is the expert work; the memo is assembly." In its account, an engineer runs the simulations and then loses a day or more turning the results into a document. That time goes to assembling scores, writing up the reasoning, formatting a table, and defending the result the first time someone asks "what if cost mattered more?" The skill takes on that assembly.